**Troubleshooting tool confirmations in Claude Managed Agents**

These entries concern `user.tool_confirmation`, the event a client sends to allow or deny a tool call whose tool-use event shows `evaluated_permission === 'ask'`.

**The confirmation returns a 400.** Look at `evaluated_permission` on the call you answered. If it reads `'deny'`, the server refused the call under the `auto` permission policy, with `evaluation.evaluated_permission.reason_code` set to `'high_risk'` or `'indeterminate'`. Calls of this kind are outside the confirmation flow: the agent has been given an error tool result and the session is still running. Do not send confirmations for them.

**One call was approved and others are still waiting.** A single confirmation answers a single call. When several tools are pending, every tool-use event marked `ask` needs its own `user.tool_confirmation`.

**You are unsure which ID to send.** Put the tool-use event's `event.id` in `tool_use_id`. It typically starts with `sevt_`. If your code holds an ID starting with `toolu_`, it has picked up the wrong one.

**A custom tool was allowed but nothing ran.** Permission and execution are separate for custom tools. After allowing an `agent.custom_tool_use` call, your client remains responsible for running the tool.

**The approval prompt never appears when async tools are in use.** A client that waits for `session.status_idle` before looking for pending calls can miss its cue here. With async tools just the one call pauses for a decision, and the idle event might not arrive. Trigger the prompt from the `agent.tool_use`, `agent.mcp_tool_use` or `agent.custom_tool_use` event whose `evaluated_permission` is `'ask'`.